**Q: Does putting our Console org ID in `forceLoginOrgUUID` lock Claude Code to that Console organization?**

No. With a single Claude Console organization ID as the value (listed at platform.claude.com/settings/organization), Claude Code pre-selects that organization on the Console sign-in page. That isn't a restriction you should rely on. At startup, Claude Code doesn't check which organization a saved Console credential belongs to, and a developer who was already logged in to Console stays logged in after you deploy `forceLoginOrgUUID` or `forceLoginMethod`.

A saved Console API key can still be blocked in two situations: on a machine that also requires the Claude apps gateway sign-in, or in a session that selects a cloud provider such as Amazon Bedrock.